A fund manager is about to open a new offering and has a pile of files that prospective investors will need to review. He wants them organized in folders, each with the right access controls, without setting up every file by hand.

In Juniper Square, such a collection is an offering data room, and the data-room-builder skill in the Juniper Square plugin for Claude builds one, or adds to an existing one, from the files of the GP (general partner, the fund's manager). It reads the PPM (private placement memorandum) or teaser to get the deal terms, lays out the folders, and uploads each file with NDA, watermark and download settings. If the manager finishes more documents later, the same data-room-builder skill can add them to the room already in place.